A regional job board must lower its Claude spend, but employers like the polished postings and the product manager refuses any drop in quality. The site rewrites postings live and also refreshes its skill tags weekly.

The Claude Platform has four "free win" levers that cut spend at the same quality: prompt caching, token hygiene (trimming unneeded tokens), a prompt audit against the model being run, and batch processing. They move a workload toward the cost-to-intelligence frontier, the line along which cost and intelligence trade against each other.

Batch processing carries a condition. Its 50% discount is paid for in latency, so it fits only work that can wait up to 24 hours. The weekly tag refresh qualifies; live rewriting does not. The developer applies caching, trimming and the audit to both jobs, and batches the weekly one.